**Q: Can one of those live web pages that Claude saves use someone's webcam or mic? We're on a third-party (3P) deployment of Claude Desktop.**

Yes, if an administrator allows it. Those pages are called live artifacts, and Claude Desktop v20.3155.1 (2026-12-24) added the setting `artifactsDeviceAccessEnabled` for 3P deployments. It was off by default. When it is `true`, a live artifact can ask each person for the camera or the microphone.

Consider where the recording can go before you enable it: the artifact can save what it captures, or send it to Claude. On Windows there is one extra step, because the camera works once the app has restarted. If a Windows user gets no camera after you change the setting, have them restart Claude Desktop.